**Q: Review caught a break that CI missed in anthropics/terraform-provider-anthropic, and the author has fixed the provider code. That closes it out, doesn't it?**

No. REVIEW.md in that repository has the reviewer state, in each breaking-change finding, whether CI's `breaking-changes` job caught the break. If the job missed it, the fix is not complete until `tools/tfcompat` catches it too. `tools/tfcompat` is the tool behind that job, which has Terraform validate, plan and plan to destroy the same configurations and state under the base and the head, and fails on anything the head treats worse. One situation is handled differently: where the job cannot see the class of break at all, because it happens while talking to the API, the reviewer asks for a provider test instead.